**Once Claude calls my batch tool, I assumed it runs the inner tools itself. Is that right?**

It doesn't. A batch tool is a tool you define so that Claude can send a list of other tool calls in one request, and your code has to execute every invocation in that list. The Python example from the Claude Academy course "Claude with Google Cloud's Vertex AI" loops over the invocations and passes each name and its arguments to `run_tool`, your main tool routing function. It collects a `tool_name` and `output` for each call and returns the list.

```python
def run_batch(invocations=[]):
    batch_output = []
    for invocation in invocations:
        name = invocation["name"]
        args = invocation["arguments"]
        tool_output = run_tool(name, args)
        batch_output.append({"tool_name": name, "output": tool_output})
    return batch_output
```